**Q: I typed `/clear` in Claude Code and the Chrome tabs Claude was using vanished, along with another tab in the same group. Is that a bug?**

No. The tabs Claude opens are tied to your Claude Code session, and so are any other tabs in the Chrome tab group that the Claude in Chrome extension creates for them. Typing `/clear` in a local session closes the tabs still tied to that session, including ones with pages open.

Two exceptions apply:

- If an agent from this session, such as a background subagent, is still running on your machine, your pages stay open.
- In VS Code with Claude Code v2.1.347 or later, an existing tab that you picked from the `@browser:` list stays open.